**Memory and preferences in a Claude Desktop export zip file**

The export zip file that moves Claude Desktop data between computers in Claude for Government includes your memory and some app preferences. Not every preference is covered, only some. Unlike chats, which you trust, or project instructions, which you accept, memory and preferences need no step from you on the new computer after the import.